Each time it calls Claude, a vending-machine restocking agent rebuilds its tool definitions from in-memory maps that don't guarantee an order. First requests always work, yet continuations of stopped turns fail now and then with `resumption_request_changed`.

The agent uses Resumable Messages (beta, header `resumption-2026-10-08`), in which a resumption token continues a turn, and the resuming request has to match the earlier one closely. Equal values aren't enough for two fields: the JSON keys inside `tools` and inside `output_config` must also appear in the same order. Some JSON libraries and databases rearrange keys, and a request that has passed through one can be rejected with this error.

The developer should make the order stable, either by building both fields from order-preserving structures or by serializing them once at the start of the turn and reusing that text for every later request.